The report-builder skill is part of Anthropic's Small Business plugin, published in the GitHub repository anthropics/knowledge-work-plugins. It takes a plain-English description of a recurring report and turns it into a repeatable one. The skill defines the metrics, pulls them from whatever data sources are connected, and delivers a chat summary along with an XLSX workbook. It then saves the report's definition, so the same report can be run again on demand or on a schedule.